# Administrator questions about MCP servers in Claude Code

**If we configure nothing, what can our users connect?**
Any MCP server they choose. That is Claude Code's default for everyone who runs it.

**How far can an administrator restrict this?**
As far as disabling MCP entirely, with a fixed approved set as another option. Administrators can also hand servers to every user. The restrictions reach the servers Claude Code loads on its own, and the claude.ai connectors that Claude Code fetches count among them.

**Which settings and files are involved?**
To filter what users configure, use `allowedMcpServers` and `deniedMcpServers`. To add servers beside the users' own, use the `managedMcpServers` managed setting. To deploy a fixed set, use the `managed-mcp.json` file. Each restriction pattern is built on the mechanisms that fit its level of control.

**We use server-managed settings. Can they distribute `managed-mcp.json`?**
No. `managed-mcp.json` is a standalone file and cannot travel through server-managed settings. When you want to deliver servers by way of managed settings, put them in `managedMcpServers`, and be aware that this does not give you the exclusive control that the file does.

**Does Claude Code have a registry where users browse approved servers and install them?**
There is no built-in MCP server registry. An organization running an approved catalog can share its list and the matching `claude mcp add` commands in a place users will find, an internal wiki for instance. It can instead distribute the servers as plugins through a managed plugin marketplace, so that users browse and install them from `/plugin`.